The Asana interactive connector brings Asana into a Claude conversation through MCP Apps, so that the tool can be opened and used in the chat. As Anthropic described it on January 26, 2026, it turns chats into projects, tasks and timelines that a team can see and execute in Asana. Users can also build and update project timelines with it.